Lena, a project manager at an architecture firm, gets help from Claude in most of her Slack channels. In the one where an outside contractor has joined as a guest, Claude is blocked, and she wonders whether something broke.

The likely explanation is a default in Claude Tag, the way teams work with Claude inside Slack, in beta on the Team and Enterprise plans. By default, Claude is blocked in channels with a guest present. As the beta stands, Claude carries the channel's access no matter who is talking to it, so a guest channel would put someone outside the organization in front of Claude's channel-scoped access.

That counts as a new kind of reach, which goes to the organization's risk owner. If Lena wants Claude in that channel, the risk owner should be consulted on departing from the default.